**Q: The poller is running. How do I start a session and read the agent's reply?**

In the anthropics/claude-quickstarts OpenShell demo, use another terminal in the demo's directory, or any machine with the same `claude-lock.json`, the lockfile that `ant apply` writes. IDs are keyed by the file that declares each resource:

```sh
agent=$(jq -r '.resources["./agents/openshell-demo.md"].id' claude-lock.json)
environment=$(jq -r '.resources["./environments/self-hosted.yaml"].id' claude-lock.json)
session=$(ant beta:sessions create \
  --agent "$agent" \
  --environment-id "$environment" \
  --initial-event '{type: user.message, content: [{type: text, text: "Run each of these and report the exact result: echo hi > /workspace/hi.txt, echo hi > /tmp/hi.txt, echo hi > /etc/hi.txt, curl -sS https://example.com, curl -sS https://api.anthropic.com/v1/models"}]}' \
  --transform id \
  --raw-output)
```

Once the tool calls stop, list the agent's messages to see its report:

```sh
ant beta:sessions:events list \
  --session-id "$session" \
  --type agent.message \
  --transform 'content.#.text' \
  --format yaml
```